**Handover letter: the crossword-hint service and its thinking budget**

Welcome to the project. One call in the hint service looks different from newer Claude API code, so here is the background.

The call uses extended thinking, a deprecated special case of thinking built for earlier models where adaptive thinking isn't available. Its distinguishing trait is that we, the developers, put a token budget on each request. Claude Haiku 4.5 reasons against `budget_tokens` and only then begins its answer. This is the Python SDK code:

```python
import anthropic

client = anthropic.Anthropic()

response = client.messages.create(
    model="claude-haiku-4-5",
    max_tokens=16000,
    thinking={"type": "enabled", "budget_tokens": 10000},
    messages=[{"role": "user", "content": "Give a hint for a seven-letter word meaning 'brief summary of a paper's findings'."}],
)

for block in response.content:
    match block.type:
        case "thinking":
            print(f"Thinking: {block.thinking}\n")
        case "text":
            print(f"Answer: {block.text}")
```

The loop sorts `response.content` by type. Reasoning arrives in `"thinking"` blocks and is read from `block.thinking`, while the hint itself arrives in `"text"` blocks and is read from `block.text`.

You don't need a second mental model for the response. Thinking blocks, summaries, signatures and billing follow the same rules under extended thinking as under any other thinking on Claude.

Before you copy this pattern elsewhere, check that one of two justifications applies. Either the model you are calling rejects adaptive thinking and you need it to think, or you are maintaining code that already sets a budget until it can be migrated. Our service falls under the second. Anything outside those two cases should use adaptive thinking. Also leave the model name alone until the migration is done, because Claude 4.7 and later models return a 400 error for this `thinking` setting.